# Resumable Messages and Server timeout in a Message Batch

Resumable Messages is a beta Claude feature that continues a long response in a later request, and it can be included in a Message Batch sent to the Message Batches API. Most other beta features can be included too. Server timeout, also in beta, is an exception: its `server_timeout_minutes` parameter returns a validation error in a batched request, because batch requests use the default server timeout.